**Is it fine to let my agent container talk straight to the internet?**

*Our Claude Agent SDK prototype has run happily with wide-open outbound access, and we're about to launch. My teammate says we need something in between. I figured HTTPS was enough. Who's right?*

Your teammate is. For a production deployment of the Claude Agent SDK, send outbound traffic through an egress proxy, which is a service that sits between the container and the destinations it calls. The proxy should do three jobs. It enforces domain allowlists, so the agent can reach only approved hosts. It injects credentials into requests on their way out. It also logs requests, which gives you a record of the calls the agent made.